A bakery chain's ordering-app team wired a "new teammate" form to a Python script that should send a Claude Console invite. The script authenticates with the team's Console Admin API key, and the invite step doesn't go through.

Inviting a member is one of the Admin API's sensitive actions. By default, a Claude Console organization accepts just one credential for these: an access token with the `org:admin` scope. An Admin API key is not sufficient.

A user with the admin role obtains the token, sets it in `ANTHROPIC_AUTH_TOKEN`, and unsets `ANTHROPIC_API_KEY`, because the SDK sends the API key when both variables are set. The default Python client then uses the token:

```python
client = anthropic.Anthropic()

invite = client.organization.invites.create(email="user@example.com", role="developer")

print(f"status: {invite.status}")
```

This sample is for Claude Console organizations; Claude Enterprise organizations have separate user-management samples.